A bioinformatics researcher uses a file-indexing tool with Claude on his Mac, launched from a program inside `/Applications/`. When he connects Claude Desktop to the institute's Linux compute node over SSH, the tool is missing from the session.

The command's path explains it. A local MCP server that a user adds under **Settings > Developer** runs on the host in a Claude Desktop SSH remote session. On a Linux or macOS host, Claude Desktop leaves out such a server when its command is a path under a macOS or Windows folder, such as `/Applications/` or `C:\`. A colleague on Windows whose server command starts with `C:\` would see the same gap on that node. The researcher should open **Settings > Developer** and look at the server's command: as long as it points under `/Applications/`, it stays out of his sessions on that host.